**Call Prep in Claude Cowork and the Sales Plugin**

A prep sheet is a short document that a sales rep reads before meeting a buyer. It answers two questions: where does the deal stand, and what should the rep ask on this call? Claude Academy teaches this as the "Call prep" use case, a Sales workflow in Claude Cowork that takes about 10 minutes.

One starting point is the Sales plugin, a package of ready-made skills for sales work in Cowork. The plugin helps a rep prospect, craft outreach, build deal strategy, prep for calls, manage a pipeline and write personalized messaging. It ships with `/call-prep` along with other skills for the deal cycle, and each of them is meant as a starting point.

The `/call-prep` skill prepares a rep for a sales call with three things: account context, research on the attendees and a suggested agenda. Its structure is already in place. The skill reads the opportunity, the call transcripts and the plan, then writes a sheet compact enough to scan a minute before the call begins.

Installing the plugin is optional. In some organizations an admin manages plugins, and the Sales plugin may not be available yet. A rep in that position skips the plugin step and writes a plain prompt instead, naming the account, the records to read and the parts of the sheet to produce. That prompt works in Cowork without the plugin, so a rep with a meeting tomorrow does not have to wait for the admin.